**In Claude Code's `acceptEdits` mode, `timeout 5 cp a.txt b.txt` ran without asking, but `timeout 5 touch c.txt` prompted me. Is that a bug?**

No, `touch` is treated more strictly than the other filesystem commands. For `mkdir`, `rm`, `rmdir`, `mv`, `cp`, and `sed`, auto-approval survives a prefix of a safe environment variable (`LANG=C` or `NO_COLOR=1`, for example) or a process wrapper such as `timeout`, `nice`, or `nohup`, provided the paths are inside your working directory or `additionalDirectories`.

`touch` doesn't get that allowance. It can prompt whenever it carries anything other than plain file paths, including an option, a glob, or a prefix like `timeout 5` or `LANG=C`.